On native Windows, quitting Claude Code alone is only part of the fix when `/ship` (opens a pull request) or `/steward` (follows up on an open one) can't locate the GitHub CLI. The terminal, editor, or app hosting Claude Code has to be closed too. Before closing them, install the GitHub CLI if it's absent. Afterward, open a new terminal, sign in there with `gh auth login`, launch Claude Code, and retype the slash command. The message that calls for this sequence is `Claude Code can't find GitHub CLI (gh)`.